Concurrency plus a single process has a consequence in the sample webhook handler for self-hosted Claude Managed Agents workers (beta). Separate webhook deliveries have their work items run simultaneously, and no item gets a process of its own. If several of your sessions attach one memory store, plan how to isolate them before using this design. The reason is that those sessions all see the same filesystem, and that includes the `/workspace` working directory and `/mnt/memory`.